"I learn by watching things run," says a staff engineer who spends much of her week reviewing pull requests and untangling an old codebase. She wants to see a company's working tools and find out whether an AI assistant can help with her two biggest chores.

The on-demand webinar "Building with MCP and Claude Code: Sentry's 0 to 1 Story" addresses both wishes. It includes live demonstrations of how Sentry uses Model Context Protocol (MCP) with Claude in the solutions it has built. It also covers practical use cases for Claude Code in professional development environments, ranging from code review automation to complex refactoring tasks. For her, the demonstrations show Sentry's solutions in action, and the Claude Code material matches the review and refactoring work that fills her calendar.